**Design note: re-authentication in a multi-device app that uses Sign in with Claude**

**Context.** Our notes app runs on desktop and mobile and uses Sign in with Claude, which is in beta. Each device stores its own tokens. Users approve offline access so that the app can refresh tokens without asking them to sign in each time. Each user has at most one sign-in connection with our app, meaning one lasting link between their Claude account and us, however many devices they use.

**How we detect lost access.** Anthropic does not notify an app when a connection ends, so the design can't depend on being told. Our signal is a refresh that fails with `invalid_grant`.

**What the signal means.** The error is ambiguous. A refresh token that expired or was replaced returns `invalid_grant`, just as an unlinked app's token does. Replacement is a realistic case for us: when someone signs in with offline access on the desktop, that sign-in ends the earlier tokens, and the phone's next refresh fails even though nothing was unlinked.

**Decision.** On `invalid_grant`, the device shows a signed-out screen with a sign-in button and waits. The user starts the sign-in, which asks for offline access.

**Rejected option.** We considered launching the sign-in automatically. With tokens kept per device, each new offline-access sign-in ends the tokens on the user's other devices. An automatic sign-in on the phone would cut off the desktop without the user having asked for anything, so the choice of when to sign in stays with the user.

**Copy.** The screen says "You're signed out" and makes no claim about why.